**Worked example: asking Claude Code to set up plugin.json**

Suppose a developer is using plugin-dev, the Plugin Development Toolkit from anthropics/claude-plugins-official, and tells Claude Code that they need to "set up plugin.json". That file is the manifest of a Claude Code plugin.

**Activation.** The phrase is one of the triggers listed in the README of the toolkit's plugin-structure skill. According to that README, Claude Code also activates the skill when users ask to "create a plugin", "scaffold a plugin", "understand plugin structure", "organize plugin components", "add commands/agents/skills/hooks" or "configure auto-discovery". Questions about `${CLAUDE_PLUGIN_ROOT}` usage, plugin architecture or best practices trigger it too.

**Core content.** The skill's main file, SKILL.md, is 1,619 words long and includes the plugin manifest fields among its topics. Its remaining topics are a directory structure overview, component organization patterns, use of `${CLAUDE_PLUGIN_ROOT}`, file naming conventions, the auto-discovery mechanism, best practices, common patterns and troubleshooting.

**More detail on the manifest.** If the developer needs the full picture, the relevant reference file is manifest-reference.md, the complete `plugin.json` field reference. It describes every field with examples, sets out path resolution rules and validation guidelines, and shows minimal versus complete manifests.

**A follow-up on paths.** The developer might then ask how to keep path references portable. The skill's answer to that need is `${CLAUDE_PLUGIN_ROOT}`, which Claude Code plugins use for portable path references, and whose usage SKILL.md covers.